The engineering manager of a six-person web agency reimburses each developer for an individual Ultra subscription. She wants Claude to help review the team's code and pull requests, and she expects the former Max 20x plan to include those tools.

The Claude Code features to look at are Code Review, PR Steward, and Claude Approvals. All three are available only on the Team and Enterprise plans. Pro, Max, and Ultra don't have them, and since Max and Ultra carry the same Claude Code features, moving between those two plans changes nothing here.

To get Code Review, PR Steward, or Claude Approvals, the agency needs a Team or Enterprise plan, with developers signing in through claude.ai accounts on it. She should note the trade-off as well: MCP events, available on Pro, Max, and Ultra, isn't offered on Team or Enterprise.